**Using the User profiles page after an organization conflict**

The User profiles page (platform.claude.com/customers/user-profiles) is where a developer looks when `user_profile_already_linked` arrives with a description starting `This organization already has an active connection`. In Claude Platform OAuth linked billing (beta), the goal is another profile of the same customer that shows as **Linked**. Anthropic doesn't show which organization a profile is linked to, so confirm with the customer that it's theirs. Then bill through that profile, or unlink it and send the customer to approve again with the refused profile.